**A 400 error about a block bound to a different conversation**

A Messages API request to `claude-fable-5-2` can come back with a 400 error like this one, and resending the identical body produces it again:

```text
messages.5.content.0: Invalid `signature` in `thinking` block. The block is bound to a different conversation.
```

The cause is an edit between requests to the `system` prompt, the `tools` or earlier messages. Thinking that already follows such an edit is invalid, and a later request sent it back. The mechanism that detects this is the prefix check, which Claude Fable 5.2 requests each receive.